Agent view in Claude Code became available on May 11, 2026 as a Research Preview. Anthropic offered it on the Pro, Max, Ultra, Team, Enterprise and Claude API plans, and stated that usual rate limits apply. The feature, which manages all of a user's sessions in one place, is opt-in, and users turn it on by running:

```
claude agents
```